**Cache lifetime and background compaction in Claude Code**

Someone who does not want Claude Code to prepare its compaction summary in the background, ahead of the context filling up, can stop that with `precomputeCompactionEnabled`. Choosing how long the prompt cache lives for the main conversation is done with a different key, `promptCacheTtl`. Neither has a scope restriction among settings files, so user, project, local and managed settings all accept them.